# Code review: a bash script that changes a Claude API key's status

A teammate submitted this script, which calls the Claude API's Update API Key endpoint:

```bash
curl -s -o /dev/null \
    https://api.anthropic.com/v1/organizations/api_keys/$API_KEY_ID \
    -H 'Content-Type: application/json' \
    -H "Authorization: Bearer $ANTHROPIC_API_KEY" \
    -d '{"status": "disabled"}'
```

**Blocking: the status value.** The optional `status` parameter accepts `"active"`, `"archived"`, `"inactive"` or null. The word `"disabled"` is not among them. The author confirmed that `"inactive"` was intended.

**Blocking: the response is thrown away.** Sending output to `/dev/null` hides the reason for any failure. This endpoint puts its specific code in `error.details.error_code` in the body. An HTTP 403, for instance, can carry either `api_key_requester_unconfirmed` or `sandbox_egress_restricted`, and only the body shows which. The general HTTP errors that any method can return are also possible, so the script should keep the status code as well.

**Non-blocking: the version header.** Leaving out `anthropic-version` is permitted, since that string header is optional here. The reference example includes it with the value `2026-10-21`, and the revision follows that example.

**Fine as written.** The URL, the JSON content type and the Bearer token in `Authorization` match the reference call.

The revised script:

```bash
code=$(curl -s -o response.json -w '%{http_code}' \
    https://api.anthropic.com/v1/organizations/api_keys/$API_KEY_ID \
    -H 'Content-Type: application/json' \
    -H 'anthropic-version: 2026-10-21' \
    -H "Authorization: Bearer $ANTHROPIC_API_KEY" \
    -d '{"status": "inactive"}')

if [ "$code" = "200" ]; then
    jq -r '.status' response.json
else
    echo "HTTP $code: $(jq -r '.error.details.error_code' response.json)"
fi
```